**Why a Claude Enterprise member is still asked to approve a connector tool**

An Owner sets a connector tool to "Always allow" for the whole organization, yet one member still has to approve it. On Claude Enterprise plans, a likely cause is that member's custom role. When the role says "Always ask" and the org-wide restriction says "Always allow," the stricter permission wins. Owners and Admins may be unable to reproduce this from their own accounts, because role-based connector limits affect only members whose role is "Custom." Connectors are what give Claude access to outside services such as Slack or Linear.